Reaching Claude from C# through Bedrock, Vertex, Foundry or AWS calls for a platform client, and Anthropic's official C# SDK distributes these as separate NuGet packages. Vertex users take `AnthropicVertexClient` from `Anthropic.Vertex`. For Foundry, the class is `AnthropicFoundryClient` in `Anthropic.Foundry`. The AWS client is `AnthropicAwsClient` in `Anthropic.Aws`, while Bedrock has its own, `AnthropicBedrockMantleClient` in `Anthropic.Bedrock`. A Bedrock project, for instance, imports:

```csharp
using Anthropic.Bedrock;
```